"Can the nightly job export our stored keys as a backup?" asks the operations lead at a bike-share company. The developer had planned to read every credential that the fleet-rebalancing agent uses and copy the values elsewhere.

That export cannot be built on a vault, the credential store of Claude Managed Agents. Secrets in a vault are write-only. Reading a vault returns metadata only and never the secret values, and this applies to everyone with read access, meaning anyone with the developer role or above in the API workspace.

A nightly job can therefore inventory what is stored, but it cannot recover a `secret_value`. If the team wants a second copy of a key, it has to keep one at the moment the key is written to the vault. When a key has been lost, the developer obtains a new one from the provider and updates the credential's secret value.